An AI client's Claude Academy searches can reach Google Cloud whatever organization the user belongs to, which differs from the site's own search box, where semantic (meaning-based) search may be unavailable for an organization. The reason is that the Model Context Protocol (MCP) server handling these searches is unauthenticated. This applies wherever ranking by meaning is used by the `search_academy` MCP tool.